When a car dealership's inventory assistant stops partway through an answer, its code appends a little nudge, "Please go on," as if a customer had typed it. The developer added the trick after seeing responses end with `stop_reason` set to `pause_turn`.

The Claude Messages API calls for something simpler. These responses have a `server_tool_use` or `mcp_tool_use` block with no result, meaning that no later block carries its `id` as `tool_use_id`. To continue, the application adds the paused response to `messages` and sends the request with no `user` message after it. The API then runs the pending server tool or MCP connector call.

The nudge also conflicts with another rule: while such a call is unfinished, a `user` message can contain only `tool_result` blocks. If the assistant has the late result of an async tool call ready, it holds that result until the next response that isn't paused.